In a coding agent, the test suite takes minutes, and Claude sits idle because the application blocks until the tests end. The developer would prefer that Claude read files or update the user meanwhile.

Async tools on the Claude Messages API fit, and they need no beta header of their own. The application starts the slow work in the background and answers the call at once with a `tool_result` whose `status` is `"running"`. In Python, where `run_tests` is the slow function:

```python
from concurrent import futures

executor = futures.ThreadPoolExecutor()
running = {}  # by tool_use id

def start_tests(tool_use_id, package):
    running[tool_use_id] = executor.submit(run_tests, package)
    return {"type": "tool_result", "tool_use_id": tool_use_id,
            "content": f"Started the tests of {package}. They are still running.",
            "status": "running"}
```

The outcome follows later in a second `tool_result`. A quick tool is run directly and gets its final result, as with any tool call.